**`tool_use_input_max_bytes` and `tool_result_max_bytes`**

On the Compliance API's Retrieve remote session messages endpoint, `tool_use_input_max_bytes` caps the bytes returned for each tool-use input, and `tool_result_max_bytes` caps each text item inside a tool result. Both default to 10000 and accept up to 2147483647. Cuts fall on a code-point boundary, and a block shortened by either cap carries `truncated: true`. The value `-1` requests the server maximum, while `0` is not a valid value.

```http
GET /v1/compliance/apps/sessions/remote/{claude_remote_session_id}/messages?tool_use_input_max_bytes=-1&tool_result_max_bytes=-1
```